**In-place loading of Claude Code plugins**

An in-place load happens when a Claude Code user runs a plugin directly from a marketplace they added from a local path, for example with `/plugin marketplace add /Volumes/shared/claude-plugins`. A plugin loaded in place isn't controlled by its `version` field. At every session start, Claude Code loads whatever files the maintainer currently has there, regardless of what the version string says, so leaving `version` unchanged does not hold these users on older code.